**TypeScript SDK: I need a locked-down Claude Managed Agents sandbox that can still install from npm and talk to my MCP servers. What do I write?**

Create a cloud environment with `limited` networking and opt in to both:

```ts
const env = await client.beta.environments.create({
  name: "my_env",
  config: {
    type: "cloud",
    networking: { type: "limited", allow_package_managers: true, allow_mcp_servers: true },
  },
});
```

`type: "cloud"` runs the containers in Anthropic's infrastructure. The `limited` policy denies traffic by default. `allow_package_managers: true` opens registries such as PyPI and npm, and `allow_mcp_servers: true` opens the MCP server endpoints configured on the agent. Both flags default to `false`. The method is in the SDK's `beta` namespace, and the SDK supplies `managed-agents-2026-04-01` itself, so the call doesn't mention it.